Who requested the token, and for which audience? A federation rule for AWS STS tokens in Claude Workload Identity Federation looks at both. The requester is the IAM role whose ARN, formatted `arn:aws:iam::<account>:role/<role-name>`, sits in the `sub` claim. The audience is the value given to `GetWebIdentityToken`.

```json
"match": {"subject_prefix": "arn:aws:iam::123456789012:role/inference-worker", "audience": "https://api.anthropic.com"}
```

The role goes in `subject_prefix`, the audience in `audience`, and both live in `match`.